**My logging layer adds a "running tool…" message to the history, and now requests fail. Related?**

*The error reads "tool_use ids were found without tool_result blocks immediately after".*

That extra message breaks a Claude API formatting rule. The assistant message containing `tool_use` blocks (Claude's tool calls) must be followed directly by the `user` message containing their `tool_result` blocks. No other message may sit between the two, so keep the progress note out of the history at that position.

The error you quoted is a cue to check how your tool results are formatted. Confirm that the result message is adjacent to the call, that each `tool_use` block has a `tool_result` with a matching `tool_use_id`, and that the results come first in the content array. For async tools, the adjacency rule covers a call's first `tool_result` block.